**`--trust-workspace` and `This folder is not trusted, so`**

The `--trust-workspace` flag relates to a message found in the log of a Claude Code self-hosted runner: `This folder is not trusted, so`. The same log message also relates to MCP servers, where MCP is an open standard. Someone reading the runner's log who finds this text has those two topics to check, the flag and MCP servers.